Five sessions, 1543 lines added and 892 lines removed is the sort of activity summary a Claude Code Analytics API record provides. The session figure counts distinct Claude Code sessions that the user or API key started. The line figures are separate totals for additions and removals by Claude Code over every file. In responses from this Admin API, the paths are `core_metrics.num_sessions`, `core_metrics.lines_of_code.added` and `core_metrics.lines_of_code.removed`.